Personal Agent Skills let an individual developer extend Claude through the Claude API with a folder of instructions, scripts and resources. The common individual uses are custom document templates, specialized data pipelines, and conventions for generating or deploying code. Such a Skill runs in the code execution container, which has no network access and allows no package installation at runtime. An uploaded custom Skill is not scoped to the person who made it; it is accessible to the entire workspace it was uploaded to.